**I run a small desk and I'm curious how traders would get hands-on with Claude for their usual analysis. Do they just paste numbers into a chat window, or is there some kind of setup?**

There is a setup, at least as Anthropic describes it in its guide "The AI Investment Firm". Traders are given either Claude Code or a lightweight agent app, and that tool runs inside a sandbox. It comes with skills covering the trading desk's standard analyses, for example transaction cost analysis (TCA) or venue comparison. The trader runs one of these analyses through its skill, and Claude produces the notebook and the charts. The guide lists this as one of its four front-office trading and execution use cases, under the name "Running trader analyses in a sandbox".